An operations lead at a furniture retailer is preparing delivery notices for customers in the United States. Before any message goes out, he has setup work on three channels: getting the company registered for business texting, writing reusable WhatsApp messages, and starting on RCS. He would like a single plugin that addresses all three.

Sent, a plugin in the Claude marketplace for sending and managing SMS, WhatsApp, and RCS messages, names a setup task for each. According to its listing, it can be used to register US A2P 10DLC brands and campaigns, to author WhatsApp templates, and to launch RCS agents.

His list maps directly onto those tasks. The registration covers both brands and campaigns, and the listing states it for the US. The reusable messages are WhatsApp templates, and the RCS start is an RCS agent. The listing is at claude.com/marketplace/plugins/sent.